A researcher writing simulation code in Claude Code wants Opus 5.5 to run at high effort every time, but she doesn't want that choice to spread to the other models she uses for quick scripts.

The per-model key `modelSettings` fits, because it stores an effort level under one model's name. She adds this to `settings.json`:

```json
{
  "modelSettings": {
    "claude-opus-5-5": {
      "effortLevel": "high"
    }
  }
}
```

Opus 5.5 now stays at `high`, while other models use their own saved or default levels. The key works in user, project, local or managed settings, and `effortLevel` also accepts `"low"`, `"medium"` and `"xhigh"`. A higher-precedence settings file that sets a level for Opus 5.5, or the `--effort` flag, can still override what she saved.